**`query_metrics` and the mock alert timeline**

In the SRE agent breakout of Anthropic's `agent-sdk-workshop`, `query_metrics` generates plausible time-series data and includes a deliberate anomaly in `checkout/error_rate`. The mock alerts complement it: among the recent fires is the timeline "deploy at 11:42 → error spike at 12:03". Both pieces of mock data belong to the breakout's scenario, in which the checkout service is alerting on error rate.